**Q: Our network team is asking what to open up before we deploy Claude Desktop pointed at our own model provider. Is there anything extra depending on how we manage it?**

There is a base requirement and one conditional addition. Every deployment of Claude Desktop on third-party (3P), the mode that routes inference through a provider you configure, needs its required hosts allowed through the firewall.

If you plan to deliver configuration with the Enterprise Admin Console, also allow the console's sign-in and configuration hosts. The console is one of three delivery options, alongside MDM and a bootstrap server, so tell the network team which one you intend to use. In the setup order, network access comes after preparing the inference provider and before delivering the configuration.